Two months ago, Beatriz worked out a tricky accounting formula with Claude in VS Code, and she has treated that chat as her notes ever since. Now she can't find it. She has opened the folder where she started the conversation, turned off filters, expanded **Archived sessions**, and checked the **Cloud** tab.

The conversation may be gone. The Claude Code VS Code extension saves each conversation as a session, but Claude Code deletes sessions after 30 days by default, including archived ones. The move to **Archived sessions**, which happens by default after 14 days without activity, doesn't exempt a session from deletion.

For conversations she wants to keep from now on, Beatriz can type `/export` in the prompt box to copy the whole conversation as plain text or save it to a file.